**Q: Our MCP server fires a URL elicitation as soon as initialization finishes, so setup is out of the way early. I assumed that was good practice. Is it?**

SEP-2260 (Model Context Protocol, created 2026-02-16, Final) steers you away from it. Elicitation is how a server gathers additional user input, and one sent immediately after initialization is unsolicited, with no client request behind it. URL elicitation is the typical example of this habit. The SEP encourages implementers to make such requests lazily: wait until a client-to-server request arrives that needs the information, and ask within that request's scope. For instance, send `elicitation/create` while processing the `tools/call` that depends on the answer. The current specification takes precedence over this historical record.